**Q: Before I debug anything else: how can I tell from configuration alone whether my self-hosted Claude Managed Agents server receives model replies as a stream?**

Check the provider and one setting. A self-hosted Claude Managed Agents server streams model replies unless both of these hold: it uses the `gateway` provider, and `inference.gateway.streaming` is off. Under any other provider, replies stream, and they also stream under `gateway` with that setting on.

The default can surprise you. With the `bedrock-invoke` and `vertex-raw-predict` formats, the `streaming` setting is off unless you turn it on, so a `gateway` server that uses either format may be non-streaming even though nobody edited the setting. The answer matters when only long replies fail, because streaming and non-streaming servers need different fixes.